Region and timing both constrain anyone who wants their own encryption key for an Enterprise Frontier Safeguards workspace, a beta feature on Claude Platform on AWS. The key belongs in AWS KMS, in the same region as the workspace. It also has to come after the workspace, whose compartment ID the sample key policy in Anthropic's guide needs. Such a key is called a customer-managed key, and it becomes selectable under **Encryption key** once it has been both created and registered with Anthropic.